`gcloud iam roles undelete` and `gcloud kms keys versions enable` each repair one failure of a customer-owned Google Cloud Storage bucket in Enterprise Frontier Safeguards (EFS, in beta). The first brings back a deleted custom role and must be run within 7 days; applying your setup again won't restore the role. The second re-enables a disabled key version. When that version is scheduled for destruction, run `restore` before `enable`.